An instructor preparing a secure-coding workshop notices that students stop looking once they spot a buffer overflow. He wants an example review that keeps going. The sample output of the Claude Cookbook's vulnerability detection agent (April 22, 2026, Claude Agent SDK for Python) works as teaching material. During the bootstrap turn, which drafts a threat model from code alone, `claude-opus-4-7` examined the planted-bug file `canary.c` and listed four threats beyond memory corruption:

- Unchecked `malloc` returns in `parse_alpha` and `parse_charlie`, which allow a NULL-dereference denial of service.
- A heap address leaked by `printf("%p", p)`, which helps an attacker exploit the heap overflow and the use-after-free.
- Unvalidated handling of the `argv[1]` path, so symlinks and device nodes such as `/dev/zero` get opened.
- Silent truncation, since only the first 4096 bytes of input are read.

The draft classed the truncation as a logic bug with low likelihood.